# Incident review: a user profile linked to the wrong Anthropic organization

**Background.** Our product calls the Claude API for each customer under a user profile, an ID that identifies that customer's traffic to Anthropic. We give customers an enrollment link so they can connect the profile to their Anthropic organization in the Verification Portal at `portal.anthropic.com`.

**What happened.** A customer's engineer opened the link and logged in. The portal keeps a login session apart from the Claude Console and claude.ai, and because the engineer belonged to two organizations, it asked which one to link. Choosing the company's organization produced **Admin access needed**, since the engineer was neither admin nor owner there, and only those roles can link a profile. The engineer switched to a side-project organization they owned. The **Link your partner profile** card listed our platform, the profile ID, that side-project organization and the invitation's expiry. They selected **Link profile** and saw **Profile linked**.

Later the company's owner tried and got **This partner profile is already linked to a different organization**. A user profile links to one organization, so the portal left it where it was.

**Resolution.** The engineer, as owner of the side-project organization, unlinked the profile under **Linked accounts**. We then created a new enrollment link and sent it to the company's owner, who completed the link and stayed in the portal to view and apply for programs.

**Changes.**
- We now direct links to an admin or owner of the organization the customer intends to link.
- Our instructions ask the customer to read the organization name on the card and to choose **Skip for now**, which continues without linking, if it is wrong.